Farah starts a long refactoring job in Claude Code and walks off to a meeting. She used to keep glancing back at the terminal, and she would prefer that the agent reach her when it has news.

Claude Code's `PushNotification` tool sends a proactive push notification to the user. The TypeScript Agent SDK defines its input:

```typescript
type PushNotificationInput = {
  message: string;
  status?: "proactive";
};
```

The `message` should stay under 200 characters, since mobile operating systems truncate longer text. "Refactor finished, two tests failing" fits, while a pasted stack trace would be cut off.

Where Farah runs Claude matters too. Push delivery goes through Anthropic-hosted infrastructure, which isn't accessible from Amazon Bedrock, Claude Platform on AWS, Google Cloud's Agent Platform or Microsoft Foundry. If her team uses one of those providers, she can't count on these notifications.